A single prefix, `global.`, is all that distinguishes the two ways of naming Claude Sonnet 5 within Amazon's Bedrock service. A developer working through Amazon Bedrock (bedrock-runtime) includes that prefix and writes `global.anthropic.claude-sonnet-5`. One working through Amazon Bedrock omits it and writes `anthropic.claude-sonnet-5`. In either case the string keeps the `anthropic.` segment, which the Claude API's own ID for the model does not have.